**Before filing a bug against the screening vendor**

A golf-course booking company buys its prompt-screening server from a vendor, and a developer opens a vendor ticket whenever an entry says `webhook_error`. That rule is too broad for Inference hooks, the Claude Enterprise feature that sends prompts to an AI security server for an allow or deny verdict.

In **Recent errors**, the `webhook_error` category covers the endpoint or the connection to it. A `DlpWebhookTransportError` · `webhook_error` entry can therefore come from a network problem on Anthropic's side, so it doesn't establish that the vendor's server failed.

An entry reading `DlpWebhookRelayError` · `relay_error` places the failure inside Anthropic's systems, and the vendor's server usually received no call at all. Neither of these two types counts toward the circuit breaker, the mechanism that stops enforcement after sustained server failures.